One division of Kwame's company handles regulated data, and his draft rollout plan lists conversation recording as "nice to have" and copies the deletion period from the general company policy. The risk owner sends it back.

For a Claude Enterprise organization that handles regulated data, the Compliance API, the record carrying activity feed events, chat data and file content, moves from optional to expected. The retention window is typically set organization-wide against regulatory and contractual obligations rather than the general data policy. That call sits with the risk owner, not with Kwame, and the whole organization gets the regulated group's number.

Kwame revises the plan to recommend the Compliance API, which is generally available on Enterprise plans except for Public Sector organizations, and leaves the window to the risk owner. Whether the record meets a specific legal or regulatory requirement is for legal and compliance owners to judge.